**A tenant stares at a spinner while repairs get booked**

Renters report leaks through a property-management app, and an agent on Claude Sonnet 5.6 checks the lease, finds a plumber and books a slot. Tenants see only a spinner. The developer wants them to see each step, but not the model's deliberation.

Progress updates on Claude Platform fit this need. They are the brief notes Claude writes between tool calls, and an application can show them while Claude's reasoning stays hidden. The feature is in beta. Set `display: "updates"` in the thinking configuration and send the `thinking-display-updates-2026-08-18` beta header; without the beta, the request returns a 400 `invalid_request_error`. Every `thinking` block with text is then an update. Show nothing for empty blocks. On Claude Sonnet 5.6, notes longer than a sentence or two become updates, and shorter remarks stay `text` blocks.